# Troubleshooting: my model is on one Bedrock list but not the other

**Symptom.** A team plans to use background compaction, the Messages API beta that builds a conversation summary while turns continue. One engineer says Claude Opus 5.6 is supported on Bedrock and another says it is not.

**Cause.** Amazon Bedrock and Amazon Bedrock (bedrock-runtime) are separate entries for this feature. Both have it in beta, as do the Claude API, Claude Platform on AWS, Claude Models on Google Cloud (Google managed) and Microsoft Foundry (hosted on Anthropic or on Azure), but supported models vary from platform to platform.

**Compare the two.**

- *Supported on both:* Claude Fable 5.1, Mythos 5.1, Fable 5, Opus 5.5, Opus 5, Opus 4.8, Opus 4.7, Sonnet 5.5, Sonnet 5 and Haiku 5.5.
- *Amazon Bedrock only:* Claude Mythos 5.
- *bedrock-runtime only:* Claude Fable 5.2, Mythos 5.2, Opus 5.6, Opus 4.6, Sonnet 5.6 and Sonnet 4.6.

That makes 11 models on Amazon Bedrock and 16 on bedrock-runtime. Opus 5.6 is among the 16 and absent from the 11, so each engineer was right about one entry.

**Fix.**

1. Establish which of the two entries the application calls.
2. For Opus 5.6, use bedrock-runtime. To stay on Amazon Bedrock, select a model supported there, for instance Opus 5.5.
3. Before moving a Claude Mythos 5 workload to bedrock-runtime, note that Mythos 5 is not listed for background compaction there.

**Check after switching.** On bedrock-runtime, background compaction is offered through the InvokeModel API. The `compact-2026-09-04` beta must be placed in the body of the request.